`http://policy.local` is the address of the sandbox-local policy API in NVIDIA OpenShell, as described in the v0.1.2 Policy Advisor guide. An agent inside the sandbox reads the current effective policy from it with this request:

```
GET /v1/policy/current
```

The policy comes back as YAML. Denials and proposals have their own endpoints on the same API.